Questions about news, current events or recently published docs can require information newer than Claude's training cutoff, and some tasks depend on what a particular URL contains. On the Claude API, Claude can supply a query or a URL and have Anthropic carry out the lookup, with citations included in the returned results. The tools that do this are web search and web fetch. Both are server-side, so the developer's application does not perform the request.